**Finding network settings for a scheduled task's environment**

To change what a Claude Code cloud scheduled task (research preview) can reach, first consider whose environment it is. If your organization shares it, you see it read-only, and an Owner uses the **Cloud environments** page in admin settings. For your own, click the task at claude.ai/code/routines and choose **Edit** from the menu beside its name. Look below **Trigger**, or in **Advanced settings > General**, for the cloud icon with the environment's name. Click it, hover over the listed environment and use the settings icon. That selector is labeled **Cloud environment**. Organizations with the unified HIPAA configuration follow a separate procedure.